**Uncoded `403 permission_error`: two causes to check**

`403 permission_error` with no error code can mean either of these in Claude Platform linked billing (beta) on the Claude API:

- A customer's access token was sent to an endpoint that doesn't take it, such as Message Batches. Resend as your operator service account.
- Anthropic doesn't bill your organization directly, so it can't bill customers on your behalf. Bill customers from an organization that pays Anthropic directly.

Creating a batch also returns it when Anthropic has limited your organization to billing customers.